# Upgrade guide: adding built-in or MCP tools to a custom-tool client (Claude Managed Agents, TypeScript)

Suppose your Claude Managed Agents client began with custom tools only, so its `switch (event.type)` has cases for `agent.custom_tool_use` and `session.status_idle` and nothing else. Once the agent also uses built-in tools or MCP tools, that switch has a gap: approval requests from those tools arrive as `agent.tool_use` and `agent.mcp_tool_use` events, and no case answers them.

**Add one branch.** When `evaluated_permission` is `"ask"`, the call is paused for your decision, and the reply is a `user.tool_confirmation`:

```typescript
case "agent.tool_use":
case "agent.mcp_tool_use":
  if (event.evaluated_permission === "ask") {
    await client.beta.sessions.events.send(session.id, {
      events: [{
        type: "user.tool_confirmation",
        tool_use_id: event.id,
        result: (await approve(event)) ? "allow" : "deny",
      }],
    });
  }
  break;
```

You write `approve()`. It can ask a person or apply your own rule, and it should deny when the run is unattended.

**Keep the idle check.** An idle status with the stop reason `requires_action` means the session is waiting on your client, so the loop must stay alive to reply:

```typescript
case "session.status_idle":
  if (event.stop_reason.type !== "requires_action") {
    break loop;
  }
  break;
```

**Keep the startup order.** Await `client.beta.sessions.events.stream(session.id)` first, then send the `user.message` while the stream is open.

**Keep the custom tool replies.** They are still tied to the `id` of the `agent.custom_tool_use` event, a value like `sevt_abc123`. A confirmation carries it as `tool_use_id`, and a `user.custom_tool_result` carries it as `custom_tool_use_id`.